**Q: We run quick support chats and very long research sessions on the Claude API. Should compaction be on for both?**

Expect a benefit only from the long ones. Compaction is the server-side edit that summarizes the conversation and continues from the summary, and it pays only in sessions long enough to need it.

Anthropic measured two runs for the platform documentation. On the long run, compaction took roughly a third off the bill. On the short run, it saved nothing. Your research sessions are therefore the candidate, and the quick chats are not. Treat the one-third figure as directional rather than guaranteed, and measure your own workload. The summarization call is itself billed like any other request.